**My Claude Code hook has `"if": "Bash(git *)"`. I figured that only catches commands that start with git, so a chained or nested git call would slip past. Is that how it works?**

It looks deeper than the first word. The `if` field filters a hook by tool name and arguments, and for Bash, Claude Code checks each subcommand, including commands inside `$()` and backticks. With `Bash(git *)`:

- `git push` runs the hook, because the command name matches.
- `npm test && git push` runs it, because the subcommand `git push` matches.
- `echo $(git log)` runs it, because the nested `git log` matches.
- `echo $(date)` doesn't, because no subcommand matches `git *`.

The check is best-effort. Input that can't be split into subcommands runs the hook with the pattern unapplied.